Before launching a podcast-summary feature, a developer must give her team a cost forecast. She planned to reuse the budget sheet from an earlier Amazon Bedrock project, but the new feature will call Claude through Claude Platform on AWS, which Anthropic operates and which is billed through AWS Marketplace.

The term she needs is Claude Consumption Unit. Pricing for Claude Platform on AWS uses Claude Consumption Unit rates, and Anthropic's pricing page covers them at https://platform.claude.com/docs/en/about-claude/pricing#claude-platform-on-aws-pricing. Her forecast should be built on those rates.

She should also avoid assuming that an earlier discount still applies, since negotiated discounts and private offers do not transfer automatically from Bedrock. After launch, she can compare the forecast with the usage and cost shown in the Claude Console, which she enters by signing in through the AWS Console.